**Onboarding conversation: a new engineer meets the fallback credit retry**

Priya opened the Python service's refusal handler and asked what the token was for. Marcus explained that fallback credit, a beta feature of Claude's Messages API, lets a retry on another model pay the cache read price for what the first model had read from cache. He gave one illustration: 100,000 cached tokens on a fallback model priced at $5 USD per million input tokens cost $0.625 USD to cache again, or $0.05 USD with the token. Read prices differ between models, he added, so other models give other numbers.

They read the handler together.

```python
def send(model, messages, token=None):
    return client.beta.messages.create(
        model=model,
        max_tokens=1024,
        cache_control={"type": "ephemeral"},
        messages=messages,
        fallback_credit_token=token or anthropic.omit,
        betas=["fallback-credit-2026-07-01"],
    )


response = send("claude-opus-5-5", messages)
details = response.stop_details
if details and details.type == "refusal":
    token = details.fallback_credit_token
    if details.fallback_has_prefill_claim:
        blocks = [block for block in response.content if block.type != "tool_use"]
        if blocks and blocks[-1].type == "text":
            blocks[-1] = blocks[-1].model_copy(update={"text": blocks[-1].text.rstrip()})
        messages = [*messages, {"role": "assistant", "content": blocks}]
    response = send("claude-opus-4-8", messages, token)
```

"The outer branch is the plain retry," Marcus said. "Detect a refusal, take the token, resend to `claude-opus-4-8`."

Priya asked about the filter in the inner branch. It prepares the partial answer for continuation, he said. Tool calls without a result are dropped first, and then `rstrip()` trims the final block if that block is text.

Her last question concerned hosting. The beta is offered on the Claude API, Amazon Bedrock (bedrock-runtime included), Claude Platform on AWS, Microsoft Foundry, and both the Anthropic managed and Google managed versions of Claude Models on Google Cloud. Amazon Bedrock and the Google managed version have no workspaces, so they tie the token to the caller identity.